Suppose a raw Workload Identity Federation (WIF) exchange request on Claude Platform puts a workspace's display name in `workspace_id`. That value is not a well-formed `wrkspc_...` ID and is not the literal `default`, so the request is refused. A garbled `federation_rule_id` gets the same treatment, as does a body that lacks a required field such as `assertion`. All three mistakes come back from `POST /v1/oauth/token` with HTTP status 400 and the error type `invalid_request_error`, formatted in the standard API error shape.